A project-level data retention mode on Amazon Bedrock's `bedrock-mantle` endpoint overrides the mode set for the account. When a company configures zero data retention (ZDR) for end customers and sets the account to `none`, any project with its own mode keeps following that mode. Each such project therefore needs changing too. Two cases call for your Anthropic account team first: a project that serves Claude Fable, and one set up for Enterprise Frontier Safeguards.